Each release of a ski resort's guest-services backend leaves the server answering with errors for a short while. The developer asks whether an "agent is waiting" notification that lands in that gap gets a second chance.

With Claude Managed Agents webhooks (beta, header `managed-agents-2026-04-01`), it does, within a small limit. Anthropic makes up to three delivery attempts in total for each endpoint and event, and spaces them with jittered exponential backoff between 5 and 120 seconds. All attempts carry the same top-level `event.id`, so the resort's handler can recognize a repeat.

One exception matters during releases. A response that triggers auto-disable is never retried. If the deploy script answers with a `3xx` redirect to a maintenance page, the endpoint is disabled on that first attempt and no second try follows.